When the API refuses subscription logins for a Claude organization, nothing on the user's machine reverses it. Editing local settings, setting environment variables and passing CLI flags all leave subscription access off. Claude Code describes this state with the message "Your organization has disabled Claude subscription access for Claude Code · Use an Anthropic API key instead, or ask your admin to enable access".